**How to ask Claude for a change from inside an artifact**

Claude's Artifacts feature gained a beta, announced in Anthropic's Claude changelog on November 30, 2026, in which a change request is typed directly inside the artifact. These steps follow the beta as it was described on that date.

**Before starting**

Check the account and the platform. The beta was rolling out to some Pro, Max, and Ultra accounts, and it was offered on Claude on the web, Claude Desktop, and mobile browsers. The artifact matters too: it has to be an eligible one, and it has to be one that you can edit.

**Steps**

1. Open an eligible artifact that you can edit.
2. Find the Claude icon in the corner of the artifact and select it.
3. Type what you would like changed. Your plan's usage limits apply from this moment, because requests use them as soon as you start typing.
4. Look over the result. The edit is saved as a new version of the artifact.
5. If the change is not what you wanted, reverse it with Undo.

**After an edit**

Versioning applies to every edit made this way. A second request produces another new version, which Undo can also reverse. Deciding on the change before step 3 is sensible, since typing is what begins drawing on the plan's limits.